**Setting the hosts of a Claude Tag network rule from the shell**

To make a Claude Tag Bundle Domain (a network rule of a Bundle) cover both `example.com` and `*.example.com`, put the Bundle's identifier in `BUNDLE_ID`, the rule's identifier in `DOMAIN_ID`, and the key in `ANTHROPIC_API_KEY`, then run:

```bash
curl https://api.anthropic.com/v1/organizations/claude_tag/bundles/$BUNDLE_ID/domains/$DOMAIN_ID \
    -H 'Content-Type: application/json' \
    -H 'anthropic-version: 2026-10-21' \
    -H 'anthropic-beta: experimental-claude-tag-2026-10-21' \
    -H "Authorization: Bearer $ANTHROPIC_API_KEY" \
    -d '{"match": {"hosts": ["example.com", "*.example.com"]}}'
```

Only `match.hosts` is in the body, so the rule's other fields are unchanged. The command calls Update Bundle Domain, which the Claude API offers in beta.